More reps, a rerun, and the decision to keep a change all fall outside the approval a person gives at a check-in for the next change; that approval extends only to the build and to one pass of each eval run already agreed. Between build and run Claude does not pause again, but it posts a single line, needing no reply, that separates what was tested without a model, such as unit tests or an offline run, from what the paid run will exercise first. Anthropic's single-agent-loop skill in anthropics/single-agent-loop-kit sets these limits.